# Memo to Claude Console administrators: how your settings meet agent settings

Developers in your organization are deploying agents on Claude Managed Agents (beta). Several protections depend on choices made above the level of a single agent.

**The Capabilities page applies to sessions.** At platform.claude.com/settings/capabilities you can turn off web search or web fetch, or restrict their domains. If you turn a tool off, the agent receives an error result for each call and the session keeps running. If you restrict domains, every search result and fetched URL must clear your restrictions and also the tool's own domain lists.

**Ask developers to set their own lists.** Both `web_search` and `web_fetch` should have `allowed_domains` in every type of environment. An environment's `allowed_hosts` limits these tools only when its networking is `limited`. Agents in `unrestricted` environments or self-hosted sandboxes get no web tool limit from the environment.

**Recognize an environment mismatch.** A developer may report that web research broke and suspect your settings. In a `limited` environment, an enabled web tool whose `allowed_domains` has an entry outside `allowed_hosts` makes session creation fail with a 400 error, and a session update that adds such an entry fails the same way. Sessions started by a deployment, whether scheduled or run manually, are created despite the mismatch, and the tool returns nothing from hosts outside `allowed_hosts`.

**Workspaces separate vaults.** A vault stores secrets for sessions, and anyone who can start sessions in a workspace can reference that workspace's vaults. Place workloads of different trust levels in separate workspaces and confine each workload to one. Where possible, use a Workload Identity Federation rule enabled only in that workspace, which issues short-lived Claude API access tokens in place of a long-lived key that could leak. Otherwise, issue an API key scoped to the workspace.